# Glossary: five terms for Claude message threads

**Message thread.** A conversation that Claude Platform keeps on the server for a short time, so that later turns upload the new messages instead of the whole history. It is different from a session thread in Claude Managed Agents.

**Messages API.** The API that supports message threads, reached at `/v1/messages`. Its support for threads carries beta status, and that status is the same on every model, whether the request names `claude-opus-5-6`, `claude-sonnet-4-6` or `claude-haiku-5-5`.

**`thread`.** The request parameter that puts a `/v1/messages` call on a message thread. The first request sends the full conversation, `system` and `tools` together with:

```json
"thread": {"type": "create"}
```

Later requests leave out `system` and `tools`, send the messages since the previous response, and point back to that response:

```json
"thread": {"type": "continue", "previous_message_id": "<previous id>"}
```

**Beta header.** A header that opens experimental features and new model capabilities to a developer before they join the standard API. Message threads list exactly one as required: `message-threads-2026-08-12`. Using a thread therefore takes two additions to an ordinary Messages API call, the `thread` parameter and this header. The response is the usual message.

**Thread contents.** The data that the API keeps between turns: the conversation, the system prompt and the tools. These are held in memory and encrypted under a server-managed key. A thread also holds a fingerprint of the fixed fields, which it uses to check later requests. Files are held by reference, so each file that the conversation uses has to stay available while the thread is in use. No API exists to list, read or delete a thread.